**Using a secret from a secrets manager with the Agent Proxy**

A token kept in AWS Secrets Manager, Google Cloud Secret Manager, an environment variable, or a file can be added to Claude Code sessions' requests by a self-hosted Agent Proxy, which does the reading of the value itself. The proxy needs to know where to find the secret and which hosts may receive it. Both go in an entry in the proxy's secrets file, which is written in YAML and lives on the proxy's own machine.